A 400 error from the API was the outcome of a blank prompt in older Claude Code releases, because a message containing only whitespace was sent as is and the API doesn't accept messages without visible text. Newer releases catch the blank prompt in non-interactive mode and never make the request. The old behavior applied to every version before v2.1.229.